**Three awkward steps, one mechanism**

A product manager at an invoicing startup lists three unsolved steps for the team's Model Context Protocol (MCP) server: collecting a customer's API key, connecting an outside account, and selling a subscription. The engineers are sketching a separate workaround for each.

URL mode elicitation covers all three. The server directs the user to a URL in the browser, so the interaction bypasses the MCP client. According to MCP proposal SEP-1036 (created 2025-07-22, status Final), it answers four needs the community identified: secure credential collection without client exposure, external authorization patterns separate from MCP authorization, payment and subscription flow support, and clear security boundaries and trust models. Each step becomes an `elicitation/create` request with `mode: "url"`.

The proposal records the design as accepted; the team should build against the current MCP specification.